**Alarms and timers in Claude for Android: when they aren't created**

Alarms and timers in Claude for Android are set through the device's standard alarm and timer functions, with alarms going directly to the Clock app. If Claude isn't creating them, ensure that the device's Clock app is enabled and up to date. Also check the phone's "Do Not Disturb" settings to confirm that they aren't preventing alarms.